A Claude Desktop deployment that uses a credential helper can set the helper's timeout and choose whether the helper is re-run for silent refresh. Both values belong in the `credential` object under `inference` when the configuration is JSON:

```json
{
  "inference": {
    "credential": {
      "timeoutSec": "<integer>",
      "silentRefreshEnabled": true
    }
  }
}
```

The timeout came first, on 2026-05-19 in v1.8089.0, as the integer MDM key `inferenceCredentialHelperTimeoutSec`. Silent refresh followed on 2026-06-02 in v1.10628.0, as the boolean MDM key `inferenceCredentialHelperSilentRefreshEnabled`.